Karina Omondi is a data engineer whose team reaches Claude through Google Cloud (Anthropic managed). She needs to remove one outdated schema note from an agent's memory store, and she is already using `gcloud` on her laptop.

The beta Delete a Memory endpoint is available there through `claude.googleapis.com`:

```bash
curl https://claude.googleapis.com/v1/projects/$ANTHROPIC_GOOGLE_CLOUD_PROJECT/locations/global/workspaces/$ANTHROPIC_GOOGLE_CLOUD_WORKSPACE_ID/invoke/v1/memory_stores/$MEMORY_STORE_ID/memories/$MEMORY_ID \
    -X DELETE \
    -H 'anthropic-version: 2026-10-21' \
    -H 'anthropic-beta: agent-memory-2026-07-22' \
    -H "Authorization: Bearer $(gcloud auth application-default print-access-token)"
```

Her project and workspace ID both sit in the URL, with the location set to `global`. After `/invoke` comes the path `/v1/memory_stores/{memory_store_id}/memories/{memory_id}`, filled with the store's `memstore_...` ID and the memory's `mem_...` ID. The bearer token is produced inline by `gcloud auth application-default print-access-token`. Since no `expected_content_sha256` is attached, this request deletes the memory unconditionally.